Keeping values such as per-user gateway tokens out of the chat is the design goal of bulk attribute updates for the Claude Office add-in. The admin holds the CSV, reviews the apply script that Claude has placed beside it, and runs that script personally. Claude must not `cat` the CSV or the script, sees only pass or fail marks, and reports just how many of each there were. These instructions belong to the bulk CSV path of the `update-user-attrs` command in the `claude-for-msft-365-install` plugin.